A freelance developer, Callum, once lost a week when a library he depended on changed without warning. A client now wants an interactive booking panel delivered through a Model Context Protocol (MCP) server, and Callum wants to judge the upkeep risk first.

The fit is MCP Apps, the official extension for interactive user interfaces over MCP. The MCP Apps Working Group's success criteria call for breaking changes to be rare, documented, and preceded by an appropriate deprecation and migration path. They also call for the extension specification, SDK, reference host, and examples to be actively maintained, with responsive triage of specification and SDK issues. Breaking or fundamental specification changes need working group consensus, Core Maintainer approval, and wider review. The criteria cover the extension itself, and individual apps remain their authors' responsibility. Callum can monitor changes in the modelcontextprotocol/ext-apps issues and pull requests on GitHub.